**A `tunnel_token_minted` alert fired. That means a new connect token, yes? I figured setup tokens log under another name.**

Not necessarily a connect token. For a Claude Enterprise MCP tunnel, the Compliance API records both kinds of token under shared activity names. Creating a connect token produces `tunnel_token_minted`, and so does creating a setup token. Revoking either kind produces `tunnel_token_revoked`.

The activity name alone therefore doesn't say which kind was involved, and one pair of alert rules covers both. An unexpected token of either kind deserves a look. The connect token is what authenticates the tunnel client's outbound connection, and an attacker who has it together with a setup token can add their own certificate authority (CA). An Owner or Primary Owner can create both tokens.